**`workflow_run.status_idle` at the budget**

`workflow_run.status_idle` signals that a dynamic workflow run in a Claude Managed Agents session (beta) is idle. When the session reaches its budget, every open run pauses and stays open, and each run that wasn't already idle gets this event. An interrupt sent during the pause doesn't end any run. It also brings no second `workflow_run.status_idle`, because the runs are paused already.